"Our Differentiators" is the part of the competitive-brief skill's battlecard, in Anthropic's marketing plugin, that turns from the competitor to your own company. On this one-page reference for sales and marketing teams, the section lists 3-5 specific ways your product or approach is different. Each entry has three parts: the differentiator itself, why it matters to the customer, and proof.